**The `compliance_review_item` object**

`compliance_review_item` is the `type` value of the JSON object that Get Review Item (`GET /v1/compliance/review/items/{item_id}`, beta Compliance API of the Claude API) returns with a 200 status. It describes one stored item that the owning organization can read for review. Besides `type`, its top-level fields are:

- `actor`
- `content_expires_at`
- `created_at`
- `details`
- `item_id`
- `organization_id`
- `read_reason`
- `user_profile_id`
- `workspace_id`

`actor`, `user_profile_id` and `workspace_id` can be null. Read the item and save any copy you need by `content_expires_at`, since it can stop being readable sooner.